**Refused halfway through a search, then rejected on retry**

Henrik's market-news agent was partway through a series of server-side web searches when the model declined. His handler resent the identical request to the fallback model with the refund code attached and received a 400 saying the token must be redeemed by continuing the partial response.

The beta Messages API's `fallback_credit_token`, which refunds the cache-miss cost of retrying a refused request on the fallback model, has a rule for this case. A token minted in the middle of a server-tool loop, where the partial content was continuable, may only be redeemed with the appended-assistant retry.

Henrik should send the same body plus one `assistant` message containing the refusal's partial text, with trailing whitespace stripped from the final text block, and its paired server-tool blocks. He attaches the token, stays in the same workspace and platform, and retries within 5 minutes of the refusal.